The settings panel of a greeting-card verse generator has two sliders, one wired to `temperature` and one wired to `top_p`, and both values go out with every request. The developer plans to move the app from Claude Opus 4 to its successor.

Anthropic launched Claude Opus 4.1 on August 5, 2025, as an incremental update to Claude Opus 4 with enhanced capabilities and performance improvements. It came with a restriction on these two parameters: a request to Claude Opus 4.1 could specify `temperature` or `top_p`, but not both.

The two-slider design therefore has to change for Claude Opus 4.1. The developer can keep the `temperature` slider and stop sending `top_p`, or keep `top_p` and drop `temperature`. A toggle that lets the user pick one control also works, provided the unused parameter is left out of the request.